A gym's coaching app draws a member's message on screen the instant they tap Send, before the server has responded. Later the agent's feed reports that a message was processed, under an identifier the app didn't create, and the developer has to work out which bubble to update.

In Claude Managed Agents, the server assigns each session event its `event.id`. Linking that ID to an optimistic message, meaning one rendered locally ahead of confirmation, is specific to each application.

Two approaches are typical. One uses the return value of `client.beta.sessions.events.send()` in the TypeScript SDK to tie the local bubble to the server's ID. The other relies on FIFO (first in, first out) ordering, matching each newly seen `user.message` ID to the oldest unmatched bubble. With the link made, the app marks the bubble acknowledged when that event's `processed_at` timestamp is populated.